**I've set up a fair number of Claude plugins and like to know what they touch before adding one. What sorts of things do Stewdio's tools work on?**

Judging by their names, most tools in Stewdio, the motion graphics plugin listed in the Claude marketplace, fall into four groups. Assets have `create_assets`, `list_assets`, `rename_asset` and `delete_asset`. Files have a matching set: `create_file`, `list_files`, `rename_file` and `delete_file`. Three tools deal with XML, namely `read_xml`, `write_xml` and `edit_xml`. Comments are covered by `create_comment`, `list_comment_threads` and `resolve_comment_thread`. Both the asset group and the file group include a delete tool, while the comment group has one for resolving a thread. These four groups account for 14 of Stewdio's 18 tools.